A newsletter tool condenses articles into short blurbs. Its output cap was sized snugly around the blurb length back on Claude Sonnet 4.6, where these requests ran with no thinking. The developer is preparing a move to Claude Sonnet 5 and plans to carry the number over.

That cap is `max_tokens`, a hard limit on total output, which counts thinking plus response text. Claude Sonnet 5 runs adaptive thinking by default on requests with no `thinking` field, so thinking can now draw on the budget that used to hold only the blurb. Any workload that ran without thinking on Claude Sonnet 4.6 should have its `max_tokens` value revisited.

There is also a recommended configuration to test. Where thinking was off on Claude Sonnet 4.6, try leaving it on in Claude Sonnet 5 and using lower levels of effort, the parameter that trades intelligence for speed and cost.